**We uploaded our charge codes as a predefined list. That means Claude confirms each code is valid in our accounting system, right?**

It doesn't. Claude does not check project tag values against your finance systems. In the project tags beta on Claude Enterprise plans, choosing "Predefined values only" limits what users can pick to the list an owner supplied, and that is all the list does. A code that is wrong in your books can still be picked if it's on the list. With "Any value," users enter their own text, which isn't checked against your finance systems either.

To add new codes, an owner opens the tag on the Project tags page and clicks "Add values" or "Import CSV." The beta Admin API can also add values to a tag's list.